# How to fill in a plugin submission for Anthropic's directory

These steps take a Claude plugin hosted on GitHub through the developer portal at claude.ai/directory/manage.

1. **Start.** Select **Submit new**. At **What would you like to submit?**, choose **Plugin bundle**.

2. **Source.** In **Repository**, enter the GitHub URL or the short form `owner/repo`. Pasting a link to a folder on a branch makes the portal fill in the path and branch for you. If the plugin isn't at the repository root, set the optional **Plugin path** to the folder that holds `.claude-plugin/plugin.json`.

3. **Validate.** While still on **Source**, select **Validate** to run the directory's validation checks. When a finding blocks submission, correct it in the repository, push the fix, and validate again. Each result applies to a single commit, so any push to the branch after validating calls for another **Validate** before you continue.

4. **Listing details.** Look over how the plugin will appear in the directory.

5. **Data handling.** Answer the four questions: whether the plugin reads or stores personal data, whether it sends data to services other than its declared connectors, how long it keeps data, and whether it's intended for people under 18.

6. **Compliance.** Confirm that Anthropic can reach you about the submission at the contact email shown, then select every one of the four acknowledgements.

7. **Review and submit.** Confirm the details, choose how new versions reach the directory, and select **Submit for review**.